**`httpx2>=2.0` in, `httpx-aiohttp` out**

`httpx2>=2.0` and `httpx-aiohttp` move in opposite directions when a project adopts the `anthropic` Python SDK 1.x. The first is declared as a dependency, on the condition that the project's own code imports `httpx2`. The second is dropped from the project, and where an environment still has it installed, one command removes it:

```bash
pip uninstall httpx-aiohttp
```